While reading through a forecasting skill's instructions, a research software engineer notices tool names that do not exist in her lab's setup, and she worries the run will stall on them.

The prompts in the prompts/ folder of Clinical Trial Forecast, a skill in Anthropic's anthropics/life-sciences repository, name connectors called clinical_trials, pubmed, biorxiv, chembl and fda, and tools called WebSearch and web_fetch. The skill acknowledges that a task may have none of these.

It tells each sub-agent, the agent running one step, to map every name onto what it is allowed to use. "WebSearch" means web_search, if allowed, and web_fetch is likewise used only if allowed. The biorxiv, chembl and fda connectors are used only if allowed too. When a prompt names any other tool that the sub-agent lacks or may not use, the instruction is to skip it.